**How fast did agent building spread at ABC Legal after that steering committee exercise? I'm trying to get a sense of the timeline.**

It took weeks. Within one week, all 15 members of ABC Legal's steering committee had working Claude Managed Agents. They then returned to their own teams and trained others, and within a month roughly 50+ agents were running across the legal document delivery company. Every one of these agents has a name, an owner and a single job. According to Anthropic's August 2026 customer story, ABC Legal has an agent at most stages of the legal filing process and the operations around it.